The design document for a podcast app lists three Claude features: condensing a transcript into show notes, rendering those notes in Spanish, and answering a listener's one-off question about a historical figure named in an episode. A teammate proposes wrapping each one in a tool definition "for consistency."

None of them calls for tool use, the Claude API mechanism in which Claude requests an operation and code runs it. Tool use doesn't fit when the model can answer from training alone, and summarization, translation and general-knowledge questions all belong to that group. It also doesn't fit one-shot Q&A with no side effects, because with nothing to run, a tool has nothing to do.

The app sends the transcript or question as a user message and reads the text reply. A tool becomes appropriate for a different feature, such as writing the finished notes to the episode's record.